**The `running` status and what it permits**

The `running` value of `status` turns a custom tool call on the Claude API into an async call when it appears on the first `tool_result` that your application sends for the call:

```json
{
  "type": "tool_result",
  "tool_use_id": "toolu_01",
  "content": "Started job 12. The tests are still running.",
  "status": "running"
}
```

This block is called a running result. Until the work ends, Claude can call other tools, risky ones included. A deploy or a payment might be requested before an approval or check has passed, so your own code must enforce those gates.